# Decision guide: choosing the revenue number in a growth pulse

The growth-pulse skill in Anthropic's Small Business plugin (repository anthropics/knowledge-work-plugins) has Claude write a growth brief, the pulse. These questions settle which revenue figure it reports.

**Is QuickBooks connected?** If so, QuickBooks is the revenue source. It holds realized revenue, the number that ties to the books. Payment processors and storefronts then contribute channel and product splits only.

**Should several sources be added together?** No. The skill tells Claude to pick one revenue source per pulse and to say which one it picked. Summing across systems double-counts, sometimes by more than double.

**What is each other source best for?** Stripe and PayPal are best for settlement timing, fees, refunds and subscription revenue. Square is best for in-person and per-location revenue. Shopify is best for order counts, SKU-level revenue and repeat purchase rate.

**Can CRM deal value stand in for revenue?** It cannot. The skill treats deal value as a forecast, and weighted pipeline is never to be presented as money earned.

**Is a single source safe from double-counting?** Not automatically. According to the skill, the QuickBooks sales-by-customer summary emits a parent summary row and a separate total row for the same customer whenever sub-customers or jobs exist. The two rows carry the same amount, and both appear in the report's own top-customer list. Before ranking customers or computing concentration, Claude is to filter out rows whose metadata type marks them as a total. Without that filter, one customer fills two slots in the ranking and the concentration figure comes out inflated.